**Q: Zoom Component View: minimal order of calls?**

The `zoom-meeting-sdk-web` skill in the partner-built Zoom plugin lays out this minimal architecture for Component View, the embeddable option of the Zoom Meeting SDK for Web:

```text
Browser page
  -> fetch Meeting SDK signature from backend
  -> ZoomMtgEmbedded.createClient()
  -> client.init({ zoomAppRoot })
  -> client.join({ signature, sdkKey, meetingNumber, userName, password })
  -> apply layout/style/customize options around the embedded meeting container
```

The page first obtains a Meeting SDK signature from your backend. It then creates a client and initializes it with `zoomAppRoot`, the element that hosts the meeting. Joining takes the signature, the SDK key, the meeting number, a user name and the password. Layout, style and customize options are applied around the container that holds the embedded meeting.